Light yellow (`#FFF2CC`) in the tabular-review skill's Excel grid means a cell is `unclear` or `needs_review`, while light gray (`#EFEFEF`) means `not_present`. An unfilled cell is one whose state is `answered`. This color code for the `Review` sheet, the workbook's main grid, is defined by the Excel Output Spec in the corporate-legal plugin of anthropics/claude-for-legal.